**We adopted Inference hooks a long while back, and requests still reach our server with no signature headers. A colleague says to reject them all. Is that safe?**

Check with your administrator first. The general rule for Inference hooks (Claude Enterprise organizations only) supports your colleague: enabling the feature requires a signing secret, and once your organization has one, every request Anthropic sends is signed, the connection test included. Your AI security server should therefore reject unsigned requests.

You may be the one exception. An organization that enabled Inference hooks before the secret was required keeps sending unsigned requests until its administrator generates a secret. If that describes you, accept unsigned requests only until the administrator confirms the secret exists, then start rejecting them.